A game developer keeps a shortcut in her project folder that points to a shared assets directory elsewhere on the disk. She lets an agent write in the project and wonders whether it can alter the assets by going through the shortcut.

On Linux and macOS, Anthropic Sandbox Runtime (srt) judges a write by where it lands, after symbolic links are followed. Her link sits inside an allowed write path, one listed in `allowWrite`, but it leads out of that path, so it gives the command nothing and the write is refused. The reverse arrangement behaves differently. A symbolic link that leads into an allowed write path works like any other name for that place, and a write through it succeeds. What counts in both cases is the destination, not the location of the link.